**Top-level effort changed, but Claude Fable 5.1 answers as before**

A developer edits the top-level `output_config.effort` halfway through a chat with Claude Fable 5.1 and finds that new replies resemble the old ones. There is a known reason: the earlier replies were produced at the former level, and Claude Fable 5.1 leans toward consistency with them, which makes a top-level change a less reliable control. The better tool is a `system` message with empty `content` and the new level in `output_config.effort`, known as per-message effort (beta).